**The authentication flow sequence of the Zoom Windows Meeting SDK**

The flow sequence in the "Authentication Flow Pattern" guide of the Zoom plugin for Claude lists these steps for authenticating on Windows:

1. Initialize the SDK with `InitSDK`.
2. Optionally register a Network Connection Handler for proxy detection and wait for `onProxyDetectComplete()`.
3. Create the auth service with `CreateAuthService`.
4. Set the event listener with `SetEvent`.
5. Call `SDKAuth` with the JWT (JSON Web Token).
6. Process Windows messages.
7. Wait for the `onAuthenticationReturn` callback.

Only the second step is marked optional.